**A laptop with our Claude compliance key on it got stolen. I'd like to check the logs first and only revoke if someone actually used it. Reasonable?**

Reverse that order. When a Compliance Access Key or an Admin API key leaks, delete it immediately. Deletion takes effect on the next request. Then audit the Compliance API's Activity Feed for `compliance_api_accessed` activities by that key, and rotate any downstream credentials the key could reach.

The logs can't support the decision you want to base on them. Some Compliance API calls leave no activity in the Activity Feed, and that includes calls that succeed. Finding no `compliance_api_accessed` entry for the key therefore doesn't show that it went unused, so the audit can tell you some of what happened but can't clear the key.